A developer at a logistics company is connecting the firm's own encryption key to Claude. The check in the Claude Console fails, so she plans to try again from a script, hoping the programmatic route is more forgiving.

Switching routes will not change the result. For customer-managed encryption keys (CMEK), **Verify** in the Claude Console, **Add** on claude.ai, and the Admin API's validate call all run the same check on the key. In the Claude Console, a failure of that check appears as **Connection failed**. Her time is better spent on the known causes for her key provider, which differ for AWS KMS, Google Cloud KMS, and Azure Key Vault. If none of the known causes fits, she contacts her Anthropic account team.